# The Release Pipeline of the Claude Agent SDK for Python

The Claude Agent SDK for Python is developed in the GitHub repository anthropics/claude-agent-sdk-python and published on PyPI as `claude-agent-sdk`. A release begins in one of two ways. The automatic flow is triggered by a bump in the version of the Claude Code CLI bundled with the package, and the manual flow is started from the GitHub Actions UI. Either way, the work ends up in one reusable workflow, `build-and-publish.yml`.

That workflow carries out the release. It builds platform-specific wheels on 5 OS targets, publishes to PyPI, updates the version files, has Claude generate a changelog entry, pushes to `main`, and creates a git tag together with a GitHub Release.

Each wheel is built on its own GitHub Actions runner and carries a tag naming the platform it is for:

| Runner | Platform tag |
|---|---|
| `ubuntu-latest` | `manylinux_2_17_x86_64` |
| `ubuntu-24.04-arm` | `manylinux_2_17_aarch64` |
| `macos-latest` | `macosx_11_0_arm64` |
| `macos-15-intel` | `macosx_11_0_x86_64` |
| `windows-latest` | `win_amd64` |

The same workflow is the one that PyPI trusts. Uploads use PyPI trusted publishing, and the `claude-agent-sdk` project trusts `build-and-publish.yml`, whose `publish` job does the upload in the `production` environment. PyPI checks the workflow that runs the upload job, not the workflow that called it. The two callers, `publish.yml` for manual releases and `auto-release.yml` for automatic ones, therefore need no entry of their own. If `build-and-publish.yml` is renamed, or if the upload moves to another workflow or out of the `production` environment, the matching change has to be made on PyPI.